**Worked Example: From a New Skill to a Zip Archive with the Beta Skills API**

This example follows a developer using the Claude API's beta Skills API to create a skill, add a version to it, and later download that version's content. Only methods and paths are shown. The placeholders `{skill_id}` and `{version}` stand for the identifier of a skill and of one of its versions.

The developer begins with Create Skill, a POST to the top-level path:

```
POST /v1/skills
```

Next comes Create Skill Version. Versions sit underneath their skill, so the path includes the skill's identifier:

```
POST /v1/skills/{skill_id}/versions
```

Some time later the developer wants a copy of the content and starts by looking over the skills. List Skills uses the same path as Create Skill, with GET in place of POST:

```
GET /v1/skills
```

To see which versions the skill has, the developer calls List Skill Versions. This again reuses a path from earlier, the one that created the version, and changes only the method:

```
GET /v1/skills/{skill_id}/versions
```

The last request goes to Download Skill Version Content, which adds the version and the segment `/content` to the path:

```
GET /v1/skills/{skill_id}/versions/{version}/content
```

That call downloads the chosen version's content as a zip archive. Across the five requests, the two POST calls created a skill and a version, two GET calls listed skills and versions, and the final GET fetched the archive.